An orchestra's two-person tech team keeps plain Kubernetes manifests and pushes them with `kubectl apply`, including the connector that lets Claude search the sheet-music catalog. One of them is trying to confirm that the certificate refreshes itself and can't tell what to look for.

For this install, that check doesn't apply. Every `kubectl apply` install of a Claude Enterprise MCP tunnel uses the "Your own server certificate" option, and that option skips the check for automatic renewal. Checking the daily renewal is for installs on the setup token or "Your own CA" options.

The team set two expiry dates itself: one for the server certificate and one for the certificate authority (CA) behind it. Before those dates, it renews the server certificate and replaces the CA. The connect token needs a third reminder, and its date is on the tunnel's page in claude.ai.